**Q: I assume each card from the law-student flashcards skill (anthropics/claude-for-legal) is plain markdown with its review data attached. Correct?**

Correct. Every card is a markdown block headed `### Card [N]`, with this structure:

```markdown
### Card [N]
**Q:** [question — one concept, one card]
**A:** [answer — the rule, one or two sentences]
**Source:** [outline section, casebook page, class note date]
**Bucket:** new
**Last reviewed:** —
**Next review:** [today's date]
**Notes:** [optional — distinctions, exceptions, traps]
```

Q covers a single concept, and A gives the rule in one or two sentences. Source points to an outline section, casebook page or class note date. Bucket, the card's Leitner-style recall group, starts at `new`. Last reviewed begins as a dash, and Next review is set to today's date. Notes is optional and holds distinctions, exceptions and traps.